Instead of asking coworkers for recommendations, Sam would like to look through published add-ons for Claude himself. He is on the Free plan at home and a Team plan at work, and he sometimes codes in a terminal.

The plugin directory is what he wants. He browses it on the plugins page at claude.ai/customize/plugins. In chat it is available on Free, Pro, Max, Ultra, Team, and Enterprise plans, while in Cowork it is available on paid plans, so his home account covers chat only. At work the directory may be absent, because on Team and Enterprise plans an Owner can remove it as a source for the organization.

In Claude Code v2.1.287 and later, he browses it from a session:

```
/plugin directory
```